**Q: I figured only managed settings could override my telemetry variables. But sessions started by our self-hosted environment runner ignore my OTLP endpoint too. How come?**

Managed settings aren't the only thing with that effect. A self-hosted environment runner, and likewise the desktop app, can place an OTLP endpoint in the environment that it launches Claude Code in. When that happens, Claude Code treats developer-set variables the way it does under managed settings and removes them, while the variables supplied by the runner or the app are kept. A per-signal endpoint of your own, such as `OTEL_EXPORTER_OTLP_LOGS_ENDPOINT`, is therefore dropped. This behavior requires Claude Code v2.1.251 or later.